The Minimal Working Example in the Zoom plugin's Windows Video SDK guide includes the Windows and Zoom Video SDK headers, opens the SDK namespace with a macro, sets the domain and fills a session context whose token is a JWT. Its delegate overrides `onSessionJoin()` and `onError(ZoomVideoSDKErrors err, int detail)`.

```cpp
#include <windows.h>
#include "zoom_video_sdk_api.h"
#include "zoom_video_sdk_interface.h"
#include "zoom_video_sdk_delegate_interface.h"

USING_ZOOM_VIDEO_SDK_NAMESPACE

// inside main():
ZoomVideoSDKInitParams params;
params.domain = L"https://zoom.us";

ZoomVideoSDKSessionContext ctx;
ctx.sessionName = L"test";
ctx.userName = L"Bot";
ctx.token = L"your-jwt";
ctx.audioOption.connect = false;
```